"RAG and Agentic Search" is a module of the Claude Academy course "Building with the Claude API", where RAG is short for Retrieval Augmented Generation. It has seven lessons: Introducing Retrieval Augmented Generation, Text chunking strategies, Text embeddings, The full RAG flow, Implementing the RAG flow, BM25 lexical search and A Multi-Index RAG pipeline. It sits between the tool use module and Features of Claude.